Fetching an email's attachment in Zoom Mail has its own OAuth scope, `email:read:attachment`, also given as `email:read:attachment:admin`. An app that needs the mailbox profile looks to `email:read:profile`, and one that lists the mailbox's history of events looks to `email:read:history`; both of those have `:admin` variants as well. The three scopes come from the Messages.Attachments, Mailbox and History tables of `granular-scopes.md`, the Zoom plugin's scope reference in Anthropic's knowledge-work-plugins repository.